When a helper agent hiccups, a restaurant-menu translation service starts a fresh job for that language. Lately it has been producing two Portuguese menus, because the original helper came back and finished its work too.

Claude Managed Agents (beta) distinguishes these cases on the session stream of a multiagent session, where each agent runs in its own thread:

| Event | Meaning |
|---|---|
| `session.thread_status_running` | The thread started activity |
| `session.thread_status_rescheduled` | The thread is rescheduling after a retryable error |
| `session.thread_status_terminated` | Sent after an unrecoverable error, among other causes |

The service had been treating the rescheduled event as fatal. It should show "retrying" for that `session_thread_id` and keep listening. An unrecoverable error surfaces as the terminated event, though that event also follows archiving or the end of an advisor consultation, so it isn't proof of failure.